**`normalize_subtasks` in the Claude API orchestration-mode example (Python)**

`normalize_subtasks` cleans up the `subtasks` input of the Workflow tool, the custom tool through which the orchestrating model (`claude-opus-5-6` in this Anthropic Python SDK example) fans work out to parallel subagents. It accepts an array, an array JSON-encoded as one string, or a newline-separated list. A string goes to `json.loads` first. If parsing fails, it is split with `splitlines()`, or wrapped as a one-item list when it contains no newline. Only non-empty strings are kept, each one stripped.

```python
def normalize_subtasks(raw) -> list[str]:
    if isinstance(raw, str):
        try:
            raw = json.loads(raw)
        except json.JSONDecodeError:
            raw = raw.splitlines() if "\n" in raw else [raw]
    if not isinstance(raw, list):
        return []
    return [task.strip() for task in raw if isinstance(task, str) and task.strip()]
```